The Claude Code wrap-up allowance, a small capped extension that lets Claude Code finish an in-progress step after the five-hour session limit is reached, works differently by plan. Pro subscribers get it up to once per weekly usage period. On Max it can apply every time a five-hour session limit is reached, within the weekly limit. Verified Ultra accounts have no five-hour limit, so it doesn't apply to them. An Ultra account under a temporary limit receives it as Max does until that limit is removed. The allowance is rolling out gradually.